Threshold compaction (beta), the Claude Platform feature that summarizes older context once a token threshold is reached, supports six Opus models and four Sonnet models. The Opus IDs are `claude-opus-4-6`, `claude-opus-4-7`, `claude-opus-4-8`, `claude-opus-5`, `claude-opus-5-5` and `claude-opus-5-6`. The Sonnet IDs are `claude-sonnet-4-6`, `claude-sonnet-5`, `claude-sonnet-5-5` and `claude-sonnet-5-6`.